**Configuring individual computer tools in the Claude Messages API**

Settings for the tools inside `computer_toolset_20260801` are supplied one tool at a time, and none of the per-tool fields is required. Finding the key for a given tool is a matter of reading its `tool_use` blocks: a member called with `name: "zoom"` is configured under the key `zoom`. The Claude Messages API names the object that gathers these per-member fields `ComputerToolsetConfigs`.